**Q: Zoom Video SDK, Windows: which object controls cloud recording, and what do its calls return?**

That is `IZoomVideoSDKRecordingHelper`, which the partner-built Zoom plugin's cloud recording example (anthropics/knowledge-work-plugins) obtains from the SDK with `getRecordingHelper()`. Five of its methods return a `ZoomVideoSDKErrors` value: `canStartRecording()` checks whether a recording can start, and `startCloudRecording()`, `stopCloudRecording()`, `pauseCloudRecording()` and `resumeCloudRecording()` start, stop, pause and resume it. The sixth, `getCloudRecordingStatus()`, is different: it returns the current `RecordingStatus`. The example compares the error results against `ZoomVideoSDKErrors_Success`:

```cpp
ZoomVideoSDKErrors err = m_recordingHelper->pauseCloudRecording();
if (err == ZoomVideoSDKErrors_Success) {
    std::cout << "Recording paused" << std::endl;
    return true;
}
```